Yusuf administers Claude for a media company that uses it on Google Cloud (Anthropic managed). He is signed in with gcloud and wants to take a finished campaign's workspace off the list tied to the company's tracing backend, but he doesn't know which host or credential to use.

He needs the beta Remove a Telemetry Destination Workspace endpoint, which removes one workspace from a telemetry destination's workspace list. On Google Cloud the request goes to `claude.googleapis.com`, with the project in the path and a gcloud access token as the bearer token:

```bash
curl https://claude.googleapis.com/v1/projects/$ANTHROPIC_GOOGLE_CLOUD_PROJECT/locations/global/claudeOrganization/invoke/v1/organizations/telemetry_destinations/$DESTINATION_ID/workspaces/$WORKSPACE_ID \
    -X DELETE \
    -H 'anthropic-version: 2026-10-21' \
    -H "Authorization: Bearer $(gcloud auth application-default print-access-token)"
```

`DESTINATION_ID` is the `tdst_...` value and `WORKSPACE_ID` the `wrkspc_...` value. Under an `include` list the workspace's spans stop; under `exclude` they start.